Managed Agents on Claude Platform handle thinking differently from the Messages API. Thinking, Claude's reasoning before an answer, is always on, and the agent definition has no `thinking` field. Tuning happens through effort, which is set on the agent's model and changes how readily and deeply Claude thinks. A session signals thinking with `agent.thinking`, one of its session events, and that event contains no text.